**I've wired up a few Zoom Apps, but I can't find `ZOOM_APP_BASE_URL` anywhere in Marketplace. It must be mandatory and hidden in some settings page, surely?**

It is optional, and its value is one you set yourself. The partner-built Zoom plugin in Anthropic's knowledge-work-plugins repository describes `ZOOM_APP_BASE_URL` in its Zoom Apps SDK environment variables reference as an internal base URL alias. The instruction is to set it to your deployed app origin, and no Zoom Marketplace location is listed for it. A similarly named key, `ZOOM_APP_URL`, is different: that one is the URL loaded by the Zoom client, is usually required, and is found under your Zoom App's Basic Information (Development URL / Home URL).